**Design note: duplicate-safe custom tools for Claude Managed Agents with async tools**

Our client answers custom tool calls in Managed Agents sessions that use async tools (beta, header `managed-agents-2026-04-01`). The same work can come before us more than once, in three different ways, and each has its own handling.

*A new call after we end one.* We set our own time limit for every call that our code answers. When the limit passes, we end the call. The agent might then call the tool again, so each tool is written so that a repeated call is safe.

*One call listed twice.* After a reconnect we gather custom tool calls and any call whose `evaluated_permission` equals `ask` (`evaluatedPermission` in the Java and PHP SDKs, `EvaluatedPermission` in C# and Go). The primary thread's events include the calls of its subagents, so a subagent's call can show up in two lists. We keep a single entry for each call.

*A call we already started.* We keep a record of started calls. After dropping the calls that need no answer, we check the others against that record and don't start any recorded call again. Its result goes out when the work finishes. Where the work was lost, we send an error result stating that the outcome is unknown.

The permission field can't tell us whether we allowed a custom tool call earlier, because an allowed custom tool call continues to show `ask`. If we already allowed the call, we run it and return its custom tool result without confirming again.